A librarian's assistant built by Noor on Claude has to handle follow-ups: a patron asks about one paper and then types "who else worked on that?" Noor is trimming her Python agent definition and considers dropping the line that passes earlier turns along.

She should keep it. The LangChain XML agent in the Claude Cookbook tutorial "Claude RAG agents with LangChain v1" (March 14, 2024, `langchain` 0.1.11, model `claude-opus-5-5`) maps `chat_history` into the agent's inputs because, without it, tool usage has no context of previous interactions. The mapping that opens the agent's chain is:

```python
{
    "input": lambda x: x["input"],
    # without "chat_history", tool usage has no context of prev interactions
    "chat_history": lambda x: x["chat_history"],
    "agent_scratchpad": lambda x: convert_intermediate_steps(x["intermediate_steps"]),
}
```

The helper `convert_intermediate_steps` formats tool calls and their results as XML. The tutorial's prompt, `hwchase17/xml-agent-convo`, places `chat_history` under "Previous Conversation:".